**New to this. What does a single skill look like when the Claude API lists it?**

In the example 200 response for the beta List Skills endpoint (`GET /v1/skills`), an item in the `data` array looks like this:

```json
{
  "id": "skill_01JAbcdefghijklmnopqrstuvw",
  "created_at": "2024-10-30T23:58:27.427722Z",
  "display_name": "display_name",
  "latest_version_id": "latest_version_id",
  "source": {
    "type": "custom"
  },
  "type": "skill",
  "updated_at": "2024-10-30T23:58:27.427722Z"
}
```

That makes seven fields: `id`, `created_at`, `display_name`, `latest_version_id`, `source`, `type` and `updated_at`. Watch the shape of `source`. In the response it is an object such as `{"type": "custom"}`, whereas the `source` query parameter used for filtering is a plain string. The top-level `type` of the item is `"skill"`.